A new marketing hire at a furniture retailer knows what he wants customers to receive next month, but he has not yet learned where every setting lives. He wonders whether he could just say what he wants in ordinary sentences.

The Attentive plugin's listing in the Claude marketplace says he can. It describes the Attentive MCP server, which connects an Attentive account to Claude and other AI assistants. According to the listing, marketers can build, launch and analyze messaging programs by describing what they want in plain language.

One condition applies to him. The channels and features available depend on his Attentive account and its enabled capabilities. What he can ask for is therefore set by his employer's account, and a colleague at another company might have a different set of options.